Red, again. A check written for a bedtime-story generator sends the same Claude API request twice and fails whenever any token count differs between the two responses. It fails on runs where the developer can see tokens being read from the cache.

The check tests the wrong condition. A prompt-caching cache probe, a scratch script that sends one representative request twice with byte-identical content, does print four usage meters for both requests: `input_tokens`, `cache_creation_input_tokens`, `cache_read_input_tokens` and `output_tokens`. Its failure exit hangs on just one of those eight values. The probe exits non-zero if the second request's `cache_read_input_tokens` is zero.

The developer should keep printing everything, remove the equality comparison, and base the exit code on that single value. Reruns are not free: the probe spends real tokens and may execute the project's tools, so it runs only with approval.